A chief operating officer is testing a foreign market with two hires and asks the company's lawyer how hard it would be to let them go if the experiment fails.

The international-expansion skill in Anthropic's employment-legal plugin does not answer that from its own knowledge. It puts the matter to outside counsel as item 3 of its briefing request, Termination, in three parts. First, what are the notice requirements and severance obligations? Second, how difficult is termination in practice? The request names protected-cause standards, social-selection rules in RIFs (reductions in force) and reasonable-notice common-law exposure as points to cover. Third, what documentation standard should the company establish from day one?

The briefing goes out at the start of the outside-counsel engagement and asks for cites to primary law, so the lawyer's reply to the COO rests on local counsel's answers.